# Briefing: LP-Facing Work in the Carta Investors Plugin

**What it is.** The Claude marketplace lists Carta Investors as a plugin that operates via the Carta MCP (Model Context Protocol) server. According to the listing, its skills are write-capable and cover querying and updating investor data, performance benchmarks, regulatory reporting, AGM deck generation, brand extraction and more. Two of the skills concern a fund's dealings with its LPs, or limited partners.

**Closings.** With `carta-closings-companion`, a fund's closings are worked from chat. A user can list the closing contacts for a fund or see who its prospects are. Progress can be checked with questions like "which LPs have countersigned?" and "what have LPs entered so far". The skill goes beyond lookups, since a user can also ask it to invite a named investor to subscribe.

**The annual meeting.** AGM stands for annual general meeting, and `carta-agm-deck-builder` makes the branded slide deck shown to LPs for it. The content comes from the fund manager's live Carta fund data, which includes:

- performance and the NAV (net asset value) trend
- benchmarks
- portfolio companies
- capital deployed
- LP geography

**The hook.** Alongside its skills, Carta Investors ships with a `PreToolUse` hook. Its timing is given in one line on the listing: "Runs before a tool call".